A user's most recent model choice in Claude Desktop's Code model picker started being remembered on 2026-06-11, a change in v1.12603.1 called model-picker memory. Moving forward and backward through in-app search from the keyboard also arrived in that version, through two new shortcuts named Find Next and Find Previous.